**Q: I've had a skill folder called `anthropic-skills` in my repo for ages and it worked fine in Claude Code. After updating, it's gone. Surely I can name a skill whatever I like?**

That name is now off limits. Claude Code reserves `anthropic-skills`, along with any name that starts with `anthropic-skills:`, for skills synced from claude.ai. It doesn't load any of these items when they use such a name:

- a skill folder
- a frontmatter `name`
- a file or subfolder in `.claude/commands/`
- a saved workflow

Your folder used to work because Claude Code loaded skills and commands with these names before v2.1.282. Rename the folder and restart the session to load it again.